A loop that adds one Claude Tag Bundle to many Slack channels will get `400` on any channel that an on-call setup manages, and the same status comes back when removing a Bundle there. Using the on-call Bundle itself also yields `400` in either direction. On the channels and workspaces where the call succeeds, their settings stay as they were. This is how attaching and detaching a Bundle work in the beta Claude Tag API for Claude Enterprise organizations only.